`CMA_orchestrate_issue_to_pr.py`, a Claude Managed Agents notebook in Anthropic's claude-cookbooks repository, drives an issue all the way to a merged pull request (PR) through a mock `gh` CLI in about 5 minutes. It uses the `orchestrate/` fixture: a mock `gh` script that persists state in `.gh-state/`, an `issue_42.json` describing a vague Unicode bug, and a small `src/` + `tests/` repo with the bug planted. Before it can merge, the agent has to recover from a CI failure mid-flight and address a docstring nit from the review bot.